# Troubleshooting an Intercompany Recon in Claude Cowork

When Claude Cowork reconciles two entities' subledgers, most disappointments trace back to the prompt or the working folder that Cowork reads from.

**The differences are not grouped the way my team groups them.** Give Cowork your own categories. Writing "timing, rounding, true breaks" once in the prompt returns a workbook already sorted into those buckets.

**Items that belong together were left unmatched.** State the matching method. References are never perfectly aligned from one entity to another, so ask Cowork to "fuzzy-match by amount and reference." That picks up the near-misses a VLOOKUP would drop.

**I want certainty about which exchange rate is used.** Provide the rate yourself by putting your FX rate sheet in the working folder. Cowork then reads the month-end rate from the file you trust instead of using a figure it looked up.

**The layout differs from our usual workbook.** Drop last month's recon into the folder. Cowork matches its tab structure, column names, and tie-out cells.

**I am clearing tiny differences manually.** Set a rounding threshold in the prompt, for example "treat anything under $25 as rounding", so pennies do not need clearing by hand.

**The Finance plugin is not available to me.** This can happen when an admin manages plugins and has not yet made it available. Skip that installation step. The Finance plugin, which supplies the `/journal-entry` skill, is optional for this task, and a reconciliation prompt works in Cowork without it.